**Lindy's customer growth after adopting Claude Sonnet 3.5**

Lindy, an AI-powered automation platform on which businesses create AI agents, implemented Claude Sonnet 3.5 as the default model for those agents. According to Anthropic's case study of the company, Lindy has achieved 10x customer growth since making that change. The case study lists the 10x figure as one of its headline results.